If you are not an organization admin, the Claude Console will not let you pick a service account as the linked account for a new Developer API key. That choice is reserved for admins. A team that wants its Claude API key to act as a service account therefore needs an organization admin to create it in the Console, and the resulting key is called a service account key.